**Handover note: the product-description generator (PHP, Claude on Amazon Bedrock)**

You are inheriting a small PHP job that writes catalogue text with Claude Opus 5.5 through Anthropic's official PHP SDK. It began life on the Claude API with `Anthropic\Client` and now uses the Messages-API endpoint on Amazon Bedrock. This is the core of it:

```php
use Anthropic\Bedrock\MantleClient;

$client = new MantleClient(awsRegion: 'us-east-1');

$message = $client->messages->create(
    model: 'anthropic.claude-opus-5-5',
    maxTokens: 16000,
    messages: [
        ['role' => 'user', 'content' => 'Describe a ceramic teapot in two sentences.'],
    ],
);
```

**Leave the prefix in place.** The move to Bedrock altered two things, the client class and the model ID. Bedrock IDs start with `anthropic.`, so the string above is correct as written.

**Credentials.** `MantleClient` picks up AWS credentials from the environment, and it depends on `composer require aws/aws-sdk-php` to do so. The old `ANTHROPIC_API_KEY` in the deployment settings is what `Anthropic\Client` read (that client also accepts another configured credential such as an `ant auth login` profile). The `ANTHROPIC_FOUNDRY_API_KEY` you may see in a neighbouring service is for `Foundry\Client` on Microsoft Foundry.

**Region argument.** On this constructor the name is `awsRegion:`. If you borrow code from our Google Vertex AI service, note that `Vertex\Client::fromEnvironment()` uses `region:`, with a value such as `'global'`, together with `projectId:`.

**Upgrade requests.** Marketing has asked for Claude Opus 5.6. It is not on `MantleClient`, and neither are Claude Sonnet 5.6, Claude Fable 5.2 and Claude Mythos 5.2, so editing the model string will not deliver it.